An IT administrator at a university is connecting the Claude apps gateway to the campus sign-in system. She looks for a shared secret to paste into the configuration and finds that the system hands out certificates to applications instead.

Claude Code 2.1.284 added support for this arrangement. The release introduced certificate client authentication, named `private_key_jwt`, between the Claude apps gateway and its identity provider. The identity provider is the sign-in service that the gateway works with, and client authentication is how the gateway proves its own identity to that service.

The option is meant for identity providers that issue certificate credentials instead of client secrets, which describes her campus system. She uses `private_key_jwt` for the connection between gateway and identity provider, with the certificate credential that the provider issued.